Two employees at a medical billing company on Claude Enterprise have the same complaint. One used to start agent tasks from a browser tab, and the other left an agent running jobs in the background. Both options disappeared after the company changed a HIPAA setting.

The first employee was using Cowork in the cloud, which members start on the web or in the Claude mobile app. The second was using Dispatch, the Cowork agent that runs tasks in the background. On Claude Enterprise, both are available to use but not covered under Anthropic's Business Associate Agreement (BAA). Once the HIPAA configuration is applied to Claude Code (local mode) and Cowork (local mode), neither is available, and no setting turns them on. The covered form of Cowork under that configuration is Cowork in Claude Desktop, which an Owner turns on in Organization settings > Cowork.